`thinking-display-updates-2026-08-18` is the beta identifier for the display setting of progress updates, the notes that Claude writes between tool calls for a person watching an agent. Because the setting is in beta, every Messages API request that uses `thinking.display` set to `"updates"` has to send this identifier. In the Python SDK it goes in the `betas` argument of `client.beta.messages.create`:

```python
betas=["thinking-display-updates-2026-08-18"],
```